**AWS services used by the Claude apps gateway reference deployment?**

The reference deployment of Claude apps gateway on AWS, kept in `examples/gateway/aws` of the anthropics/claude-code repository, uses four pieces. It runs on either ECS on Fargate or EKS. The database is Amazon RDS for PostgreSQL. AWS Secrets Manager is also part of the design. Finally, access to Amazon Bedrock, which is the gateway's upstream in this example, is authenticated through an IAM role.

Keep in mind that this architecture is offered as a working example and not as a supported production deployment, so it is meant to be adapted to your own environment.